Paying for a second cache write is a cost that hand-written retry logic can face when it sends a refused Claude request to a different model. The way to avoid that cost is to redeem fallback credit. One model is excluded: if the safety-classifier refusal was returned by Claude Haiku 5.5, no fallback credit comes with it, even though writing your own retry is an approach that works for that model.